**Q: One script creates a memory store, then starts a session that uses it. Same beta header for both steps?**

No, the two steps differ. In Claude Managed Agents, creating or managing a memory store (persistent text documents for an agent, in public beta) falls under `agent-memory-2026-07-22`. Attaching the store is a session call, so it keeps using `managed-agents-2026-04-01`, even though the request body names a store. In Python, the attaching step looks like this:

```python
session = client.beta.sessions.create(
    agent=agent.id,
    environment_id=environment.id,
    resources=[
        {"type": "memory_store", "memory_store_id": store.id}
    ],
)
```

Choose the header by the kind of call being made. Don't combine them on the store-creation request, since a memory store request with both headers returns a 400.